**Do scopes on a Claude Enterprise admin key all have to come from the same API family?** *Our finance script approves spend increase requests after checking cost reports, and I'd rather not store two secrets for it.*

They can come from different APIs. One Enterprise Admin API key can carry scopes from several APIs together, and `read:analytics` (reports through the analytics APIs) next to `read:spend_limits` (the Spend Limits API) is a standard example. Your script would use `read:analytics` for the cost reports, `read:spend_limits` to see members' increase requests, and `write:spend_limits` to approve or deny them. Ask the primary owner to create the key, because an organization owner can select only Compliance API scopes.